**Q: In the Salesforce REST API, `GET /recent` returns the records that changed most recently across the whole org, right? And how do I list all the object types?**

No, `GET /recent` is about viewing, and it covers one person. It lists the records that the authenticated user viewed recently, and it takes a `limit` parameter.

To list object types, use `GET /sobjects`. The Salesforce API reference in the salesforce plugin of Anthropic's claude-tag-plugins repository calls this the global describe: it returns the names, labels and flags of all sObjects, which are Salesforce's object types such as `Account`. Both endpoints sit under `${SALESFORCE_INSTANCE_URL}/services/data/vXX.0/`, where `vXX.0` is the API version.